**Reference: tools in the Scriptivox plugin for Claude**

Scriptivox, a plugin in the Claude marketplace, transcribes meetings, interviews, podcasts and videos into text with speaker labels, ready to be turned into minutes, show notes or subtitles. Its marketplace listing gives the names of the tools that the plugin provides to Claude. Grouped by subject, they include the following.

**Transcripts and subtitles:** `get_transcript`, `edit_transcript`, `export_transcript`, `find_in_transcripts`, `edit_subtitles`.

**Organizing transcripts:** `open_library`, `list_folders`, `move_to_folder`, `list_workspaces`, `move_to_workspace`, `list_tags`.

**Meetings:** `open_meeting_bot`, `list_scheduled_meetings`, `cancel_scheduled_bot`, `get_meeting_participants`.

**Automations:** `create_automation`, `list_automations`, `get_automation_run`.

**Account and product information:** `get_account`, `get_credits`, `get_billing_history`, `get_pricing`, `get_product_info`, `get_supported_languages`.

A few patterns are visible in the names. Folders and workspaces each have a matching pair, one tool that begins with `list_` and one that begins with `move_to_`. Two tools begin with `edit_`, one for transcripts and one for subtitles, and two begin with `open_`, one for the library and one for the meeting bot. All six account and product tools begin with `get_`. The meeting group contains `cancel_scheduled_bot`, which sits beside `list_scheduled_meetings` and `open_meeting_bot`, while the automation group pairs `create_automation` with `list_automations` and `get_automation_run`.